**Linked billing when the customer's account can't pay**

Under linked billing (beta), Anthropic charges a linked customer's Claude Console organization for the requests that a platform sends as customer-paid. If nothing on that customer's account can pay for the usage, its requests may be refused. Adding funds is the customer's remedy, but the effect may not be instant: after the customer adds funds, the purchase can take some time to apply.